When marketing copy refers to an unknown individual, the gender-neutral choice is they/them. Person-first language should be used where it is appropriate, and culturally specific idioms are best avoided because they may not translate. These three instructions come from the inclusive language guidance in the brand-review skill, the content-checking skill of the marketing plugin in Anthropic's knowledge-work-plugins GitHub repository.